`.display(...)` on `ThinkingConfigAdaptive.builder()` decides whether thinking text comes back in a Claude API response from the Java SDK. On Fable 5/5.1/5.2, Mythos 5/5.1/5.2, Opus 4.7+ and Sonnet 5+ the default is omitted, meaning the thinking text is empty. Passing `ThinkingConfigAdaptive.Display.SUMMARIZED` is the opt-in that fills it.

```java
MessageCreateParams params = MessageCreateParams.builder()
    .model("claude-opus-5-6")
    .maxTokens(16000L)
    .thinking(ThinkingConfigAdaptive.builder().display(ThinkingConfigAdaptive.Display.SUMMARIZED).build())
    .addUserMessage("Which sorting method suits nearly sorted data?")
    .build();
```